Log triage and document review resemble web research in one respect: a great deal of material has to be read and covered, and only a small part of the job is planning and judgment. Workloads with that profile can send the token-heavy reading to cheap workers and reserve a frontier model for planning and synthesis. In Managed Agents this division is the orchestrator pattern.